Migration Guide, at `https://platform.claude.com/docs/en/about-claude/models/migration-guide.md`, works as an index. Claude Platform publishes a separate migration guide for each target model, meaning the model that an application is moving to, and this page lists those guides. A reader opens the index first, finds the entry for the target model, and then fetches that model's own guide as the next step.